Anthropic's `browser-use-demo` README, part of the `claude-quickstarts` repository, suggests asking a human to confirm two kinds of things when Claude automates a browser. One is any decision that may result in meaningful real-world consequences. The other is any task requiring affirmative consent, such as accepting cookies, executing financial transactions or agreeing to terms of service. The README also asks developers to inform end users of relevant risks and to obtain their consent before enabling browser automation in their own products.